**`zoomCampaignSdk:ready` and `waitForReady()`**

`zoomCampaignSdk:ready` and `waitForReady()` are the two alternatives for the readiness step in the Zoom Virtual Agent web lifecycle, according to the virtual-agent skill of the partner-built Zoom plugin for Claude. This is step two of six. Once the script has been injected with the API key and env, the page waits for `zoomCampaignSdk:ready` or uses `waitForReady()`. Registering event listeners and making control calls such as `open` or `endChat` come after that wait.